A mod that needs the whole terminal can have it as of Claude Code 2.1.334, provided Claude Code is in fullscreen mode. The mod's pane fills the terminal, its `Client` receives keystrokes from the first moment, and pressing Esc ends the full-terminal view. Mod authors get this behavior through two names introduced in that release: `placement: "full"` and the `Client` option `autoFocus`.